`pip install requests`, then writing `fetch_joke.py`, then `python fetch_joke.py`: Claude can issue these as three separate calls to the Claude API bash tool, and the last one finds the file that the second created. A working directory carries over in the same way, as this Python snippet shows:

```python
bash_session.execute_command("cd /tmp && pwd")
bash_session.execute_command("pwd")  # reports /tmp
```

State survives because your application sends every command to the same bash process and keeps it alive. Anthropic's example names the class holding that process `BashSession`, and `bash_session` above is an instance of it.